**The condition behind `user_profile_already_linked`**

`user_profile_already_linked` refuses an approval in Linked billing, the beta that bills Claude API requests to a customer's Claude organization. It occurs when the customer selects an organization that is already linked to another of the developer's user profiles (the developer's records for customers). The rule it enforces holds within one app and runs both ways: an organization links to only one profile, and a profile links to only one organization.